**I put `task_budget` at the top level of my request body next to `model`. Is that the right spot, and am I missing anything?**

Move it inside `output_config`. On the Claude API, a task budget, the advisory token allowance for an agentic loop, is set like this:

```json
{
  "output_config": {
    "task_budget": { "type": "tokens", "total": 64000 }
  }
}
```

The feature is in beta, so the request also has to carry the beta header `task-budgets-2026-03-13`; in the Python SDK that is `betas=["task-budgets-2026-03-13"]`. As for the fields, `type` is always the string `"tokens"`. `total` is how many tokens Claude can spend across the agentic loop, covering thinking, tool calls, tool results and output. Use a supported model such as `claude-opus-5-6`.